**Q: Unattended retry mode. Cap on how long it waits?**

Set `CLAUDE_CODE_RETRY_WATCHDOG_MAX_WAIT_MS`, which arrived in Claude Code 2.1.295. Unattended retry mode is the behavior controlled by `CLAUDE_CODE_RETRY_WATCHDOG`, and it waits out 429 and 529 errors. The new variable puts a limit on how long that waiting goes on. Keep the two names straight: `CLAUDE_CODE_RETRY_WATCHDOG` is the mode itself, and `CLAUDE_CODE_RETRY_WATCHDOG_MAX_WAIT_MS` bounds the time it spends riding out those two error codes.